Pulling campaign numbers from several marketing channels into a single unified view costs hours of manual effort, and the analysis still has to be done as well. A marketer can hand both jobs to Claude at once. Working across the multiple data sources, Claude merges the figures while it analyzes them, finding channel patterns and places where budget could shift, and it returns recommendations that the marketer can act on.